While writing input validation for an agent that operates a web-based floor-plan editor, a developer wrote one rule: every action may point at either a screen position or a page element. That rule is too loose for Claude's browser use tool (`browser_toolset_20260801`), whose member tools accept three target shapes.

| Shape | Meaning | Members |
| --- | --- | --- |
| `Target` | a coordinate or a referenced element | `left_click`, `right_click`, `middle_click`, `double_click`, `triple_click`, `hover` |
| `CoordinateTarget` | a coordinate only | `left_click_drag`, `left_mouse_down`, `left_mouse_up`, `mouse_move`, `scroll` |
| `RefTarget` | a referenced element only | `scroll_to`, `form_input`, `file_upload` |

References are tags such as `[ref_2]` returned by `read_page` or `find`. Dragging a wall therefore needs coordinates, while setting a room-name field with `form_input` needs a reference. The application validates these inputs itself, including checking coordinates against its viewport. `file_upload` is disabled by default.